An IT specialist at a manufacturing firm is building a Windows note-taking bot that enters Zoom meetings without signing in. He has a meeting number, a password, a name to display and a token for raw data, and he needs to know where each one goes.

They belong in the `JoinParam4WithoutLogin` structure of the Zoom Meeting SDK for Windows. The Windows reference in the Zoom plugin (Anthropic's knowledge-work-plugins repository) gives these fields:

```cpp
UINT64 meetingNumber;               // Meeting number
const wchar_t* userName;            // Display name
const wchar_t* psw;                 // Meeting password
const wchar_t* vanityID;            // Personal link name
const wchar_t* customer_key;        // Customer key
const wchar_t* webinarToken;        // Webinar token
const wchar_t* userZAK;             // Zoom Access Key
const wchar_t* app_privilege_token; // App privilege token (for raw data)
const wchar_t* onBehalfToken;       // On behalf token
```

The meeting number is a `UINT64`, while the rest are wide-character strings. His password goes in `psw`, the display name in `userName`, and the raw data token in `app_privilege_token`.